The **`content`** of messages from the Claude Compliance API's local session messages endpoint leaves out three things. Extended-thinking content is never included. The request's `tools[]` definitions never appear as transcript messages. The request's `system` field is never included either, although a presence-only marker message is emitted when `system` was set. Project-level instructions, such as CLAUDE.md files, are treated differently: they are included, and they appear in the message stream as a user-role context block.